"Learn to work agentically", a part of the Claude Academy course AI Fluency for Scientists (beta), draws a contrast between chatting and delegating. In a chat you direct every step, so the AI saves you time only while you are there. Working agentically means handing over a whole workflow and knowing whether you can trust the result. Learners end this part with a tested skill that does a piece of their work the way they would, and an agent that reports on their field every week.